A link to a file or folder in Folder can be open to anyone with the link, open to anyone, protected by a password, or given an end date, and it can later be stopped. When a person asks Claude for such a link, or wants to know where company sharing and invites are set, the relevant part of the Folder plugin in the Claude Marketplace is its `folder-sharing` skill.